Ads Reporting & Optimization - Automations.app is a plugin listed in the Claude marketplace. Its maker is Automations.app, and it appears under two categories, Marketing and Finances. The plugin provides 18 skills, all of them read-only. They cover cross-channel ads reporting, KPI normalization, pacing, creative and conversion diagnosis, attribution, and optimization recommendations.